**`chat:queueSubmit` in Claude Code**

`chat:queueSubmit` submits a message marked to wait its turn. While Claude is working, Claude Code queues the message and never interrupts the turn. The action belongs to the `Chat` keybinding context, defaults to Ctrl+X Enter, and requires Claude Code v2.1.247 or later. Unlike `chat:submit`, the regular Enter action, it submits the draft even while an autocomplete suggestion is highlighted.